An engineer on a warehouse analytics agent tells the model the start time once and hopes that it keeps track of how long it has been working. Twenty tool calls later, nothing in the conversation says how much time has gone by.

The elapsed-time clock, which Anthropic measured on the Claude API with Claude Opus 5.5, refreshes that information on each turn. The clock is a short piece of text that gives the elapsed time in whole seconds:

```text
[elapsed 252s]
```

The application adds it before every request, and the first request is no exception. Its place is the end of the newest `user` message. The clock is paired with a sentence at the end of the task: "Time matters here: do not spend time that can be avoided, and the earlier a correct result is obtained, the better."